New features arriving faster than 150-plus customer-facing reps could learn to sell and support them was the challenge facing one automotive AI company in an Anthropic case study. The gap opened after the product and engineering teams took up Claude Code, a change that the team said turned them into "10x engineers." The company whose product output outran its own training in this way was Impel, a maker of vertical AI solutions for dealers and OEMs.